**Decision guide: should a legacy per-user cost query set `bucket_width`?**

The legacy Claude Enterprise endpoint `GET /v1/organizations/analytics/user_cost_report`, which requires an API key with the `read:analytics` scope, can return range totals or a time series. The `bucket_width` query parameter decides which.

**Omit `bucket_width` to rank spenders over a period.** Each row then aggregates the full requested range. Both ends of that range are rounded down to the hour, so a request from 09:45 to 17:20 UTC is treated as 09:00 to 17:00. The row-level `starting_at` is null in this mode, so record the range from your own request.

**Set `bucket_width` to chart spend over time.** The choices are `1d`, `1h` and `1m`. Every row then carries `starting_at`, the inclusive beginning of its UTC bucket in RFC 3339 format, and one user can span several rows. The `ending_at` parameter becomes required, and `1m` limits the range to 24 hours.

**Do not choose narrow buckets to get live data.** Granularity does not change freshness, because the report's data is typically refreshed every 4 hours. The response's `data_refreshed_at` field gives the timestamp of the export that answered the request. If the range is so recent that no export covers any part of it, `data_refreshed_at` is null and `data` comes back empty, whichever mode you picked.

A new integration should start with `GET /v1/organizations/analytics/cost` in the Usage and Cost Analytics API, since this report is legacy.